**Q: Which secrets does Claude apps gateway need in AWS Secrets Manager? I'll be running the commands from a jump host the whole team shares.**

The AWS example (a working example, not a supported production deployment) creates three:

```bash
aws secretsmanager create-secret --name gateway-jwt-secret \
  --secret-string "$(openssl rand -base64 32)"
aws secretsmanager create-secret --name gateway-oidc-client-secret \
  --secret-string '<your-okta-client-secret>'
aws secretsmanager create-secret --name gateway-postgres-url \
  --secret-string "$GATEWAY_POSTGRES_URL"
```

Save the ARN printed by each command, because the ECS task definition points to secrets by ARN. On your shared host, don't run them as written. A literal `--secret-string` value shows up in the process table and in audit/EDR logs while the command runs. On any shared or monitored machine, write the value to a file with `0600` permissions and pass `--secret-string file://<path>`.